**Prompt-Based Hooks and Command Hooks Compared**

Claude Code hooks are automation scripts triggered by Claude Code events. The hook-development skill in the plugin-dev toolkit says they serve to validate operations, enforce policies, add context and bring external tools into workflows, and it describes two types.

Prompt-based hooks are the type that the skill recommends. They hand the decision to a language model, which allows context-aware validation:

```json
{
  "type": "prompt",
  "prompt": "Evaluate if this tool use is appropriate: $TOOL_INPUT",
  "timeout": 30
}
```

Command hooks run a bash command to perform a deterministic check:

```json
{
  "type": "command",
  "command": "bash ${CLAUDE_PLUGIN_ROOT}/scripts/validate.sh",
  "timeout": 60
}
```

| | Prompt-based hook | Command hook |
|---|---|---|
| `type` value | `"prompt"` | `"command"` |
| How it decides | LLM-driven decision making | A bash command |
| Field holding the logic | `prompt` | `command` |
| `timeout` in the skill's example | 30 | 60 |

The skill credits prompt-based hooks with four benefits: decisions that are context-aware because they rest on natural language reasoning, flexible evaluation logic that needs no bash scripting, better handling of edge cases, and easier maintenance and extension. It lists Stop, SubagentStop, UserPromptSubmit and PreToolUse as the events they support.

For command hooks, the skill gives a list of uses instead. They suit fast deterministic validations, file system operations, external tool integrations and performance-critical checks.